**HTTP 400 as a spending signal**

Status 400 (`invalid_request_error`) has a second meaning in the Claude API beyond faulty requests. It is also the response once usage reaches a spend limit that you configured, whether that limit covers the whole organization or one workspace. One workspace behaves differently: limits placed on the Claude Code workspace can produce a 429 instead. A 400 of this kind says nothing about the format of your request.